An auditor notices that raw results from TRES Finance list one wallet address twice, once in mixed case and once in lowercase, and asks whether the totals will be split. The GraphQL query `accountTxsSummary` can indeed repeat an address, for instance as casing variants of the same EVM address or as separate rows for sender and receiver context. The `tres-export-3rd-party-contacts` skill in the TRES Finance plugin merges these repeats. It builds a dictionary keyed by `accountIdentifier.lower()`, so different casings land on the same key. For each address it preserves the casing of the first occurrence and adds up the inflow and outflow transaction counts and fiat values. Entries whose `accountIdentifier` is empty or null are skipped. The auditor's address therefore appears once, with combined figures.